A contractor joins a translation agency whose subtitle pipeline already uses Claude Models on Google Cloud (Anthropic managed). At a previous job she had registered Google as a trusted token issuer with Anthropic and written matching rules, so she drafts the same steps for her first week.

Those steps belong to Workload Identity Federation (WIF) for Google Cloud, in which a workload on Cloud Run, Cloud Functions, App Engine, Compute Engine, or GKE exchanges a Google-signed identity token for a short-lived Claude API access token. The agency's setup does not need them. Users of Claude Models on Google Cloud (Anthropic managed) authenticate with Google Cloud credentials instead.

She can drop the federation issuer, the federation rule, and the token exchange from her plan, and have the subtitle pipeline sign in with its Google Cloud credentials.